The coordinator of a community language school wants tutors to be able to speak lesson-planning requests into their phones in the language they teach. Her staff covers Korean, Turkish, Ukrainian, Spanish, and Dutch, and she needs to know who can do this with Claude.

Dictation on Claude Mobile, which turns speech into a text prompt in Claude for iOS or Android, currently supports 12 languages: English, French, German, Hindi, Italian, Japanese, Korean, Portuguese, Russian, Spanish, Turkish, and Ukrainian. Four of her five languages are on that list; Dutch is not. She should also tell the tutors that support for anything other than English is in beta. Each tutor selects a preferred language the first time they tap the microphone icon, and can later pick another under "Speech Input Language" after tapping their initials in the upper right corner.